The list is done: Lena, an accountant in the middle of year-end close, has worked out with Claude what to give each relative. What remains is the tedious part. She still has to place orders, arrange to collect some items at a store, and sort out with her brother who is buying what for their parents. Claude in Chrome is the product for this stage. Once the gifts are chosen, it can be used to buy items, book pickup, and coordinate with others. It slots in at the end of a longer workflow with Claude: think through ideas that fit each person, optionally search notes and messages for forgotten hints, use web search to find specific products locally, and then turn to Claude in Chrome to carry out the shopping.